**Support reply: two failures that trace back to an unpriced model**

*Ticket:* "We use Claude Managed Agents (beta) with session budgets. One create call returned a 400 about a missing list price, although our agent's model has one. A different, older session is paused at `budget_reached` and rejects every higher budget we send. Are these related?"

*Reply:* They can share a cause. A session budget is a hard spend cap measured at public list rates, so it tracks only consumption that the platform can price.

For the failed create, the session's own agent is one of three places that are checked. The request is also rejected when a model with no public list price is used by any agent in the `predefined_agents` list of `subagents` or `workflows`, or by the advisor in the agent's multiagent configuration. Review those two next.

For the paused session, first rule out the ordinary cause: a new value at or below the consumed list cost is rejected with `budget.max_list_cost must be greater than the session's consumed list cost`. If your value is well above `usage.list_cost`, check whether the session's usage has come to include a model with no list price. Once that happens, spend can no longer be measured, the session can pause with a `stop_reason` of `budget_reached`, and budget changes are rejected. Removing the budget resumes it, as in this Python call:

```python
unbudgeted_session = client.beta.sessions.update(session.id, budget=None)
print(unbudgeted_session.budget)  # None
```

Before you run it, note that the session continues without a cap from then on. Re-adding a budget after removal returns a 400, just as adding one to a session created without a budget does.